**Can a pod in my self-hosted k3s cluster authenticate to the Claude API using its Kubernetes identity?**

Yes. Workload Identity Federation (WIF) lets a workload exchange an identity token for a Claude API access token, and self-managed Kubernetes clusters can supply that identity token themselves. This covers kubeadm, k3s, OpenShift and on-premise distributions.

The token in question is a projected service account token: an OIDC JSON Web Token (JWT) that the cluster signs for a pod. In this setup the cluster's API server plays the role of OIDC issuer. None of this is particular to k3s. Projected tokens are a native Kubernetes mechanism that every distribution uses, so the same approach carries over if you later move to another self-managed distribution.